**Q: My understanding is that once the brief-section-drafter skill in claude-for-legal has produced a section, it's finished work that can go straight into the filing. Have I got that right?**

No. The brief-section-drafter skill, in the litigation-legal plugin of Anthropic's claude-for-legal repository, produces only the first draft. It puts the emphasis on the word *draft* and states the next step in two words: "Partner edits."

The skill also defines what it is aiming at. A good brief section has four qualities: it is consistent with the case theory, cited to the record, written in house style, and checkable. The draft arrives with flags wherever a fact or a cite needs verification, and a partner edits it from there.